The unaliased `provider "anthropic"` block uses the `ant` CLI's active profile when Terraform runs at a terminal. In a Claude API configuration that also has an `alias = "admin"` block for organization resources, the active profile must therefore be the workspace login. With the beta `anthropics/anthropic` provider, check which profile is marked `*` and change it if needed:

```bash
ant profile list
ant profile activate <profile>
```